A yoga studio owner tracks prospective members on sticky notes and finally asks her assistant outright which customer-tracking product she should sign up for. The smb-onboard skill in Anthropic's Small Business plugin normally has Claude ask what an owner uses without naming vendors, but it treats the question "which CRM should I get?" as an explicit invitation. A CRM is the tool that holds leads and customers.

Even then, the skill does not have Claude pick a winner. Claude is told to describe what each connector in the category unlocks, list them alphabetically, give each the same number of words, and let the owner choose. This fits the plugin's stated neutrality between vendors. The studio owner gets an even description of each option, and the final decision stays with her.